A finance lead at a crossword-app startup asks whether splitting puzzle review into twelve small background jobs costs more in fees than one large job.

The review uses dynamic workflows, a beta feature of Claude Managed Agents in which an agent writes a program that runs many agents. One execution of the program is a workflow run, and a run has no price of its own, so there is no per-run fee to multiply by twelve. What gets billed is the tokens the run's agents use, at each model's rates, the same way as the session's other tokens.

A run's model requests also count toward the session's budget, so one spending cap covers all twelve. The budget amount is given in cents: "500" is $5. Token use is only part of a session's charges, and Claude Managed Agents pricing lists them all.